A florist marketplace wants its bouquet-description service on Azure to reach Claude, and the on-call engineer needs the directory entry created from a shell today.

Workload Identity Federation exchanges a Microsoft Entra ID token for a Claude API access token, and Entra needs an app registration representing that API as the token audience. The Azure CLI creates it:

```bash
APP_ID=$(az ad app create --display-name claude-api-federation --query appId -o tsv)

az ad app update --id "$APP_ID" \
  --identifier-uris "api://$APP_ID" \
  --set api.requestedAccessTokenVersion=2

az ad sp create --id "$APP_ID"
```

The first command makes the registration and saves its ID. The second assigns the identifier URI and requests v2.0 access tokens. The third adds the service principal so the audience resolves in the tenant.

Keep the `api://<APP_ID>` form, which Entra accepts everywhere. Entra allows `https://` identifier URIs only on the tenant's own verified domains, so most tenants cannot register `https://api.anthropic.com`.